Arjun, a graduate student, has opened the folder for Anthropic's Eval-Driven Agent Development workshop, which evaluates a Claude Managed Agent that generates slide decks. Before running anything, he wants to read what the agent is asked to do, how it is judged and where the results end up.

Four places in the repository layout answer him:

- `tasks.json` holds the 5 task prompts, which make up the test set.
- `src/graders.ts` holds declarative grader definitions, and these form the eval rubric, the criteria by which a deck is scored.
- `src/eval-runner.ts` is the harness that runs every grader on every task.
- `runs/` is where outputs land, per task.

To learn what counts as a good deck, Arjun reads `src/graders.ts`. To learn how the graders are applied to the tasks, he reads `src/eval-runner.ts`, which is a separate file from the definitions.